**Q: Our estimator hasn't signed off the generated model yet, but the quote is due this afternoon. Can claude-for-manufacturing's `quote-build` use hours from it anyway?**

Only if the estimator says so in the run. In the plugin's geometry estimate contract, the skill that builds the estimate always emits `approval.status: draft`, and only the estimator moves that status, at Gate 3. While it is `draft`, rung 3 of `quote-build`'s hours ladder is blocked for that line, so hours derived from the unconfirmed model do not reach a quote. If the estimator does tell `quote-build` to use them during the run, the internal sheet records two things: who said so, and that the model was unconfirmed.